Whether a Claude model is retired can depend on who operates the platform, because partner-operated platforms follow retirement schedules that they set themselves. Claude Sonnet 4.5 is such a case. Platforms operated by Anthropic have retired it, while a developer who reaches Claude Sonnet 4.5 through a partner is subject to that partner's schedule.